**Q: In S&P Global's earnings-preview-beta report, revenue and EPS go on one chart with two axes, correct?**

Correct. The report template for S&P Global's earnings-preview-beta skill (anthropics/financial-services repository) specifies a combo bar and line chart for revenue and EPS (earnings per share). Quarterly revenue appears as bars against the left y-axis, and diluted EPS runs as a line against the right y-axis. It covers 8 quarters, labeled with identifiers such as "Q1 FY24".

Margins get their own chart. The margin trend chart has two lines, one for gross margin % and one for operating margin %, and its y-axis shows percentages to 1 decimal place. The template supplies a helper for each:

```js
createRevEpsChart(canvasId, labels, revenueData, epsData, revLabel)
createMarginChart(canvasId, labels, grossMargins, opMargins)
```